**Q: Build broke: `external_id` and `trust_grants` are gone from beta user profiles. Replacements?**

Version 1.18.0 of the Anthropic TypeScript SDK, released on 2026-12-07, removed three fields from beta user profiles. Switch as follows:

| Removed | Use instead |
|---|---|
| `trust_grants` (and its type) | `programs` |
| `external_id` | `external_user_details.reference_id` |
| `external_user_onboarded_at` | `external_user_details.onboarded_at` |

You can still get the older format by passing the beta value `user-profiles-2026-08-18` or `user-profiles-2026-09-04`. Be careful with that route: the 1.18.0 types do not describe the older format, so the data you receive won't match what TypeScript tells you about it.